Organization linking for plan-included Claude API credits is one-to-one. A Claude Max, Ultra, or Team plan connects to a single Claude Console organization, and a Console organization can receive credits from a single plan. Subscribers can't switch the linked organization themselves, and a later change requires contacting support. For that reason, the organization to link is the one where the building will take place.